**Lowering Claude API costs: prompt caching, batches and token counting**

Three Claude API features bear directly on spending. Each became available without a beta header on December 17, 2024.

*Prompt caching* stores prompt content so that later requests can reuse it. It can reduce costs by up to 90 percent and latency by up to 80 percent. Both figures are upper bounds, and the price of reading from the cache depends on the model. Caching is controlled through a cache breakpoint, which a developer sets in the prompt. Since January 15, 2025, setting a breakpoint causes the API to read automatically from the longest prefix that was previously cached, where a prefix is the opening portion of a prompt.

The *Message Batches API* suits work that can wait. It processes large batches of messages asynchronously and charges 50 percent of the standard API cost. Its beta began on October 8, 2024.

These two features can be used together, because the Message Batches API supports prompt caching. Anthropic optimized that support on January 10, 2025 to improve the cache hit rate, meaning how often a request finds its content already cached. A team that sends thousands of questions, each beginning with the same long instructions, has a workload that fits both features.

The *Token counting API* measures a request instead of discounting it. Added on November 1, 2024, it calculates the total number of tokens in a message before that message is sent to Claude, so a developer can learn the size of an input in advance.